Before trusting any setup advice, Lucía, a platform engineer, wants to see what Claude looks at in her repository.

The answer is Phase 1, Codebase Analysis, of the `claude-automation-recommender` skill in the claude-code-setup plugin (Anthropic's anthropics/claude-plugins-official repository). The skill has Claude detect the project type from manifest files, search package.json for dependencies that inform MCP server recommendations, check for existing Claude Code config, and list common source directories:

```bash
ls -la package.json pyproject.toml Cargo.toml go.mod pom.xml 2>/dev/null
cat package.json 2>/dev/null | head -50
cat package.json 2>/dev/null | grep -E '"(react|vue|angular|next|express|fastapi|django|prisma|supabase|convex|stripe)"'
ls -la .claude/ CLAUDE.md 2>/dev/null
ls -la src/ app/ lib/ tests/ components/ pages/ api/ 2>/dev/null
```

These commands list and read files without changing them, in keeping with the skill being read-only. MCP servers, for Lucía's reference, are external tool integrations such as databases, APIs, browsers and docs.